**Can't I hand `sessions.create` a local path like `data.csv` and let Claude Managed Agents read it from there?**

The session refers to an uploaded file by ID, so the Python SDK flow has two steps. First open the file in binary mode and upload it. Then list it in `resources` when you create the session, which mounts it for the agent:

```python
with open("data.csv", "rb") as f:
    file = client.beta.files.upload(file=f)

session = client.beta.sessions.create(
    agent={"type": "agent", "id": agent.id, "version": agent.version},
    environment_id=environment.id,
    async_tools={"type": "enabled"},
    resources=[{"type": "file", "file_id": file.id, "mount_path": "/data.csv"}],
)
```

The upload comes first because session creation needs `file.id`. Both calls are in the beta namespace, and the agent and environment must exist already.